Kwame is writing a Windows tool for a community radio station that brings remote guests into a live session. He is unsure when the sound should be switched on: while joining, or after the join has finished.

For the Zoom Video SDK for Windows, the video-sdk/windows skill in the partner-built Zoom plugin gives a two-step order for audio connection timing. During the join, set the audio option so that audio does not connect:

```cpp
audioOption.connect = false
```

Then call `startAudio()` inside the `onSessionJoin` callback, which runs when the session is joined. Because that second step lives in a callback, Kwame's tool also needs a Windows message loop; the skill warns that without one, callbacks are queued but never fire. The skill points to its Production Guidelines in `examples/dotnet-winforms/README.md` for this timing rule.